**Worked Example: Interpreting an `only` List for Custom Tools**

Suppose an engineer uses the Anthropic Terraform provider (`anthropics/anthropic`, in public beta) to list Claude Managed Agents, including archived ones:

```hcl
data "anthropic_beta_agents" "example" {
  include_archived = true
}
```

The engineer wants to know where one agent's `web_fetch` tool may get its URLs. The answer is at `items.tools.agent_toolset_20260401.configs.web_fetch.url_sources`, which describes the sources that contribute fetchable URLs through three read-only attributes: `user_input`, `server_tool_results` and `client_tool_results`.

Custom tools are the concern here, so the relevant attribute is `client_tool_results`. It states which custom tools' results contribute URLs that may be fetched. Had it never been set, it would be null, and the results of every custom tool would be allowed.

In this example it is set, and `client_tool_results.only.tools` holds one entry whose `name` is the hypothetical value `find_article`. The `only.tools` list names the tools whose results contribute, so URLs in the results of `find_article` may be fetched.

Now suppose the agent's custom tool is actually called `Find_Article`. The read-only `name` string is compared exactly, with upper and lower case letters treated as different, so the entry `find_article` does not match `Find_Article`.

A one-entry list meets the size rule for `only.tools`, which runs from 1 to 128 entries, no two with the same name. A list with zero entries is rejected. The way to allow no tool's results is "none".